One script may fire many tool calls, for example a lookup for each of 20 records, and tracing what happened takes a log of all calls along with their results. It also helps to know the tool worked before any script touched it, so test it independently ahead of turning the feature on. Both habits apply to programmatic tool calling on the Claude API, where Claude calls tools from code via the code execution tool (`code_execution_20260120` or later).